The Owner of a Claude organization has become a bottleneck. Each time a team wants Claude in Slack to reach another repository or tool, the request lands on her desk, and she wants to delegate.

In Claude Tag, that access is packaged into access bundles: named sets of connections, repository grants, domains, plugins and instructions. Whether she can delegate them depends on the plan. On a Team plan, access bundles are Owner-only. On an Enterprise plan, two other roles can help. A Claude Tag admin, meaning a member whose custom role has the `Claude Tag Admin` permission, can manage bundles. A channel manager can create a bundle for their assigned channel. Pairing the Slack workspace remains an Owner's job on both plans.